Measuring what Anthropic actually received, rather than what you sent, is possible on the Claude API and on Claude Models on Google Cloud (Anthropic managed). You need a report with one row per active user profile and an extra row, where `user_profile_id` is `null`, for unattributed usage. After reading every page, set that row's `requests` against the sum across rows. The report comes from the usage endpoint of the Usage and Cost Analytics API, which is in beta. Request a short recent range, one day for example, omit `time_bucket_width`, and pass `limit=1000` and `group_by[]=user_profile_id`.